After a failed setup, or with a stack already running, adding a forward proxy to an MCP tunnel in Claude Enterprise depends on the files you wrote earlier. Docker Compose users need `.env` and `docker-compose.yaml`, and Helm users need `values.yaml`. With no such files yet, pass over setting the proxy's address. That is the situation of a new install, where the forward proxy preparation is done before Helm or Docker Compose setup begins.